When a group of similarly named Slack channels loses its Claude Tag bundles, along with the environment their pattern's rule had set, a deleted name pattern can explain it. Bundles placed on a pattern detach once that pattern's row is gone, and the environment follows them. Check what a row carries before removing it from the **Auto-join channels** table.